Anil runs a print shop and has given Claude the ability to make changes in the system he uses to pay his staff, which is QuickBooks Payroll. He assumes that this access lets Claude send out paychecks for him.

The payroll-prep skill in Anthropic's Small Business plugin says otherwise. Its rule for Gusto is that Claude stages a run, preparing it without sending it, tells the owner it is ready, and leaves the submit step to the owner. The skill applies the same rule to QuickBooks Payroll and states: "Having write access to a payroll system is not permission to run payroll, and the reversal there is no easier."

Submitted direct deposit is very hard to reverse, so Anil presses submit himself. The pause before he does is his last free chance to catch an error.